"Maximizing the value of your Claude Code sessions" is an article by Lydia Hallie, published by Anthropic on August 14, 2026. It explains how to run efficient sessions in Claude Code, Anthropic's agentic coding tool, so as to get the most value from every token. Its central argument is that being efficient with tokens does not mean using fewer of them overall. Hallie defines efficiency as making sure the tokens a session uses go towards the thing the user actually asked for.